A video game studio runs one server that receives webhooks from Anthropic and another that hosts files Anthropic downloads. The operations lead wants each server's firewall to admit only the ranges it needs.

Anthropic's outbound traffic, the requests it sends to your systems, is split across ranges by kind. These kinds can come from either `160.79.104.0/21` or `153.61.216.0/21`:

- Git hosts
- Connectors
- Webhooks
- Inference hooks
- Encryption key services
- Identity federation
- OpenTelemetry trace deliveries
- Claude Tag's connected services

File downloads can come from either `160.79.104.0/21` or `153.61.208.0/21`.

The webhook server therefore needs the first pair and the file server needs the second, with both ranges of each pair allowed. This breakdown doesn't cover every kind of traffic. On Claude Platform on AWS, OpenTelemetry trace deliveries come from other addresses, which can change.